**New to Claude Managed Agents here. How do I get my GitHub code into the sandbox where the agent runs?**

Mount it when you create the session. Claude Managed Agents (beta) takes a `resources` list at session creation, and an entry of type `github_repository` clones that repository into the sandbox. With the Python SDK, given an `agent` and an `environment` that you have already created:

```python
session = client.beta.sessions.create(
    agent=agent.id,
    environment_id=environment.id,
    resources=[
        {
            "type": "github_repository",
            "url": "https://github.com/org/repo",
            "mount_path": "/workspace/repo",
            "authorization_token": "ghp_your_github_token",
        },
    ],
)
```

Just two fields of the resource are mandatory: `type`, which has to be `"github_repository"`, and `url`. You can omit `mount_path` and `authorization_token`, along with `checkout`, though a private repository won't clone without the token.